Kwame maintains a desktop client for the Model Context Protocol (MCP). A corporate customer asks that its own login system stand between his client and every MCP server, so the company approves access before any server hands it out. He had been sketching a custom proxy to do this.

MCP's Enterprise-Managed Authorization extension already defines the arrangement. It establishes a delegated authorization flow in which the enterprise identity provider (IdP) acts as an intermediary between the MCP client and the MCP server.

Two exchanges carry the flow. First, Kwame's client requests a special type of token from the IdP, called an Identity Assertion JWT Authorization Grant, or ID-JAG. Second, the client exchanges the ID-JAG for an access token from the MCP server's Authorization Server. The IdP supplies the ID-JAG, while the access token used for MCP calls comes from the Authorization Server.